**Q: Our runbook closes the incident as soon as `status.type` equals `paused`. Is that a sound exit condition on a self-hosted Claude Managed Agents server?**

It needs one more step. The `paused` value describes the server's own records, and only those about the paused agent's own sessions. It isn't evidence that every piece of work has ended, and some work can continue after the status changes.

Add a check of your infrastructure: see which containers or pods are still running once the agent reaches `paused`. A sandbox can outlast the pause, for instance when its worker has lost contact with the server. A compromised sandbox is also beyond what a pause can stop. In cases like these you might have to stop the sandbox yourself before closing the incident.